**Same tenant, two applications: how many to add?**

Mateo, an identity engineer at a hospital supplier, has two enterprise applications in one Microsoft Entra ID tenant and wants both connected to Claude. Because they share a tenant, he planned a single entry.

He needs two. In Claude centralized management, an identity provider is one single sign-on (SSO) application in the identity service, such as an enterprise application in Microsoft Entra ID or an app integration in Okta, together with its SCIM provisioning if directory sync is used. Two SSO applications are two identity providers, even in the same tenant.

Each identity provider has at most one directory, meaning the users and groups it syncs through SCIM. Mateo adds each application as its own identity provider, using the multiple identity providers feature, which is in beta for parent organizations enrolled in centralized management, on Enterprise plans and Claude Platform.